Before Claude can send a connector user to sign in, it needs the `/authorize` and `/token` endpoints, and it has no built-in knowledge of any particular MCP server. Those endpoints come from the authorization server's RFC 8414 metadata. Claude learns which authorization server to ask from the RFC 9728 protected resource metadata, the JSON document that also identifies the MCP endpoint. The address of that document arrives with the server's `401` response: the whole discovery chain begins at the `resource_metadata` URL in the `WWW-Authenticate` header.